**Legal is asking me which agreement applies if we extend Claude's Enterprise Frontier Safeguards to the companies we sell to. I told them it's a finished, generally available feature. Was I right?**

Not on the release status. Offering Enterprise Frontier Safeguards (EFS) to your customers is in beta, so tell your legal team that. EFS is the arrangement in which eligible customers use supported Claude models while their safety data sits in a bucket that you or they hold.

As for the agreement, the offering is available under your agreement with Anthropic. The Commercial Terms of Service (https://www.anthropic.com/legal/commercial-terms) and the Service Specific Terms (https://www.anthropic.com/legal/service-specific-terms) are examples of such an agreement, so those are the documents to point legal to if they apply to your company.